Go developers who know Claude's beta tool runner have seen schemas generated from `jsonschema` struct tags. A manual loop, where your code sends each request and executes each tool, works differently: the schema is spelled out as a `map[string]any`, and every property is a further map such as `map[string]any{"type": "integer"}`. That map goes into `anthropic.ToolInputSchemaParam`, which joins a name and a description inside an `anthropic.ToolParam`.

```go
multiplyTool := anthropic.ToolParam{
    Name:        "multiply",
    Description: anthropic.String("Multiply two integers"),
    InputSchema: anthropic.ToolInputSchemaParam{
        Properties: map[string]any{
            "x": map[string]any{"type": "integer"},
            "y": map[string]any{"type": "integer"},
        },
    },
}
```